Reid Robinson, Lead Product Manager of AI at Zapier, sees AI as a powerful tool for anyone who wants to start a business. "AI makes it much easier to turn ideas into reality," he says in Anthropic's Claude Enterprise case study on Zapier. He is excited about how AI can help people without technical backgrounds build their own companies and create new things.